**Researching an implementation with source files left unedited**

You may want Claude Code to study a codebase and look into a proposed implementation while your source files stay as they are. The feature for that is Plan Mode, turned on through Shift + Tab. Starting from the prompt you entered, Claude does its analysis by reading files and by running shell commands, and it makes no edits to the source files during this work.